Hoping to save time, a consultant thinks of having Claude read every instruction file for an equity research report up front, so that it has the whole process in view before starting on the charts.

The initiating-coverage skill in Anthropic's financial-services repository says to do the opposite. The skill has five tasks, each with its own reference file of detailed instructions, and Claude is told to load only the file for the specific task being performed. The stated reason is size: "These files are very large - do not load multiple reference files at once." The right moment to read the file is at the start of that task. For the consultant's chart request, which is Task 4, Claude reads references/task4-chart-generation.md and leaves the files for the other four tasks unloaded.